Where to find every MCP message type

A developer who wants the full list of JSON message types in the Model Context Protocol (MCP), or a definitive answer on how the protocol should behave, might first open the Python or TypeScript SDK repository. Those SDK repositories are not the authority. The place that defines all message types and has the final say on MCP's behavior is a separate one on GitHub: the official MCP specification repository.